Agentic coding sessions that run for a long time, and knowledge work more broadly, are the jobs one Claude model is designed around. That same model is the suggested starting point for most workloads when a developer has no reason yet to prefer another. It is Claude Opus 5.6, and requests to the Claude API name it as `claude-opus-5-6`. Where zero data retention is in use at an organization, the data retention requirements need checking first.